A team lead at an online auction house has to brief a contractor on browser video calls in five minutes and wants a short mental map of where each feature lives.

The Zoom plugin's "Singleton Hierarchy: Navigation Guide" for the Zoom Video SDK for Web, in Anthropic's knowledge-work-plugins repository, sums the SDK up in four points. Start at `ZoomVideo.createClient()`. Get the stream only after joining, because before the join it is undefined. Use `stream.` methods for media, and `client.getXXXClient()` methods, such as `getChatClient()` or `getRecordingClient()`, for features. Subscribe to events through `client.on()`.

```javascript
const client = ZoomVideo.createClient();
await client.join(...);
const stream = client.getMediaStream();
await stream.startVideo();
client.getChatClient().send(message);
client.on('user-added', (payload) => { ... });
```

The map works because the SDK is a tree of objects: developers navigate to them from the root `ZoomVideo` module instead of constructing them.